Priya leads a data platform team that is moving older Databricks workloads off classic compute and onto serverless. The same team maintains scheduled jobs, pipelines and a few internal apps. She wants Claude to have Databricks-specific guidance across all of that work instead of one narrow tool.

The Databricks plugin in the Claude plugin marketplace fits that range. Its listing describes it as a set of Databricks skills for eight areas: the CLI, Apps, Lakebase, Model Serving, Lakeflow Jobs, Spark Declarative Pipelines, Declarative Automation Bundles (DABs), and classic-to-serverless migration. Her migration project is the last item on that list, and her jobs, pipelines and apps fall under Lakeflow Jobs, Spark Declarative Pipelines and Apps.

To get it, she opens the plugin's page at claude.com/marketplace/plugins/databricks and selects "Add to Claude."